**For a local plugin marketplace in Claude Code, should `path` be the JSON file or the folder?**

It depends on the marketplace source type. With type `file`, `path` is the marketplace file itself. Claude Code reads it in place and treats the directory two levels up as the marketplace root, the directory from which relative plugin sources resolve. For that reason, keep the file at `<root>/.claude-plugin/marketplace.json`; otherwise the root Claude Code derives won't be the one you intend.

With type `directory`, `path` is the marketplace root, meaning the directory that contains `.claude-plugin/marketplace.json`. The `claude plugin marketplace add` command picks the type from your input: a path to a `.json` file produces a `file` source, and a path to a directory produces a `directory` source.